Writing unit tests for a ski-resort concierge bot, a developer needs mock failures for its server-held conversations. She wants to know which statuses to fake and what state to assert afterward.

The bot uses message threads, the Claude Messages API beta enabled by the `thread` field and the `message-threads-2026-08-12` header. Its five codes arrive in `error.details.error_code`:

| Status | `error_code` |
| --- | --- |
| 404 | `thread_not_found` |
| 400 | `thread_fingerprint_mismatch` |
| 400 | `thread_already_continued` |
| 400 | `thread_continue_in_flight` |
| 400 | `thread_unsupported_request` |

All five are returned before the model runs. Her tests can assert that such a failure adds no tokens to the usage tally and that the failed request left the thread unchanged. One more fixture is worthwhile: some thread 400s, such as a continue request without `previous_message_id`, carry no `error_code` at all.